At a logistics company, developers get their npm packages from an internal copy of the registry. The registry administrator added `@anthropic-ai/claude-code` on request, and soon macOS and Linux users were reporting `Error: claude native binary not installed.`

The package she added is only Claude Code's meta package. It downloads the native binary, the real executable, from a separate per-platform package such as `@anthropic-ai/claude-code-darwin-arm64`. When a corporate npm mirror lacks the platform packages, that is a cause of the binary not being found after an npm install.

Her mirror must carry all eight `@anthropic-ai/claude-code-*` platform packages in addition to the meta package. They correspond to the published platforms: `darwin-arm64`, `darwin-x64`, `linux-x64`, `linux-arm64`, `linux-x64-musl`, `linux-arm64-musl`, `win32-x64` and `win32-arm64`.